**Switching approval behavior from the keyboard or the interface**

Tomás works in Claude Code from a terminal at his desk and from VS Code when he pairs with a colleague. Partway through a refactor he wants to change how Claude handles approvals, and he can't find the control.

What he is looking for is the permission mode, the session's baseline approval behavior. The way to change it depends on where he is using Claude Code:

- In the CLI, he presses `Shift+Tab` to cycle between modes.
- In VS Code, Desktop, and claude.ai, he uses the mode selector.

At the terminal, then, Tomás keeps pressing `Shift+Tab` until he reaches the mode he wants. When he moves to VS Code for the pairing session, he picks the mode from the selector, and he would do the same in Desktop or on claude.ai.